**`BetaBrowserCoordinateTarget`**

`BetaBrowserCoordinateTarget` describes a point in the browser viewport for the browser toolset of the Claude platform's beta Messages API. It has `type: "coordinate"` and two numbers: `x` counts pixels from the left edge of the viewport, and `y` counts pixels from the top edge. Each has a minimum of 0. The unit is viewport pixels, the same frame as a full-viewport screenshot.

```json
{"type": "coordinate", "x": 250, "y": 100}
```